The mark-as-eligible request for Enterprise Frontier Safeguards (EFS) in the Claude API is the same request that marks a user profile for zero data retention (ZDR). It needs a user profile to act on, so a platform creates one when the customer has none. Creating and marking can also be done together in one request. Afterward, the platform stores the user profile ID with its own record of that customer.